**`stop_reason` in a streamed Messages API response**

The `stop_reason` field of the Claude Messages API tells an application why Claude stopped generating. In a streamed response, the field depends on the event type. The opening `message_start` event includes `stop_reason` with the value `null`. The real value, such as `end_turn` or `max_tokens`, arrives in the `message_delta` event. No other streaming event provides the field, so a handler that needs the stop reason has to watch for `message_delta`.